**Where the compliance API key goes when requesting a project document**

A request for a project document in the Claude API's Compliance API authenticates with a compliance API key. The example call to `GET /v1/compliance/apps/projects/documents/{document_id}` presents that key as a bearer token, using this curl flag:

```bash
-H "Authorization: Bearer $ANTHROPIC_COMPLIANCE_API_KEY"
```

The endpoint also lists an optional `x-api-key` header, but the example does not send it. The key travels there in the `Authorization` header.